A drift-detection script at a bike-sharing company compares each bucket's access rules with an expected list, and its author needs that list for the bucket holding Claude's retained data. The CloudFormation template for a customer-held Amazon S3 bucket with Claude Platform's Enterprise Frontier Safeguards (EFS) writes a bucket policy of five statements.

| Sid | Effect | Purpose |
|---|---|---|
| `NobodyHardDeletesSlabVersions` | Deny | No permanent version deletes under `slab/` or `safeguards-data/slab/` |
| `OnlyThisStacksAnthropicRoles` | Deny | Refuses `anthropic-efs-*` roles that do not fit this stack's pattern |
| `NoAnthropicRoleUnderAPath` | Deny | Refuses `anthropic-efs-*` roles under a path |
| `RequireTls` | Deny | Refuses unencrypted connections |
| `S3DeliversInventoryReports` | Allow | Lets S3 write inventory reports |

`RequireTls` denies `s3:*` to every principal, on the bucket and on its objects, whenever `aws:SecureTransport` is `"false"`. The policy is not to be edited after deployment, so four denies and one allow is the baseline to expect.